**Design note: the adjustable model and dashboard in a Claude biotech valuation**

When Claude Opus 5.5 evaluates a biotech company from its SEC filings, trial protocol and patents, the valuation can arrive in adjustable form. In an example analysis of Meridian Therapeutics, Claude built a spreadsheet, `meridian-therapeutics-pipeline-model.xlsx`, and an interactive dashboard.

**Why the inputs are exposed.** Per-share estimates depend on the discount rate, probability weights and dilution assumptions that the user chooses. Changing any assumption in the spreadsheet recalculates pipeline NPV (net present value) and the dilution scenarios automatically. The dashboard toggles between scenarios and takes adjustments to four variables: probability of success, peak sales, discount rate and timeline delay.

**Using them after the first pass.** The initial memo is a basis for further work. Two kinds of follow-up put pressure on it.

A stress test changes the financial inputs. Ask Claude to rerun the scenarios with a lower probability of success and a higher discount rate, and to report which scenario boundaries shift the most.

A cascade question changes a scientific outcome. Opus 5.5 has the science and the financials in context together, so it can carry a trial result through to the numbers:

> Model what happens if Phase III misses the superiority endpoint by a narrow margin. Walk through the decision tree: does management pivot to non-inferiority? How does that cascade through the timeline, cash runway, and valuation?

**Reviewing the output.** Scale your checking to what an error would cost. A quick look is enough for a variable name in the spreadsheet, while any claim that moves the valuation should be followed back to the filing it came from.